**One of my developers logs in at our identity provider without trouble, then Claude Code's terminal says `Sign-in was denied in the browser.` She swears she denied nothing. How do I find out what happened?**

The Claude apps gateway refused the sign-in during the callback. In this case the browser's `/oauth/callback` page shows "Sign-in could not be completed" while the terminal shows the message she saw.

The reason is recorded in two places: after `token exchange failed` in the gateway log, and in the `session.mint` audit event. If it reads `user is not a member of an allowed group`, add her to one of the groups listed in `oidc.allowed_groups`.